# How a URL Elicitation Link Becomes a Phishing Tool in MCP

Elicitation is the Model Context Protocol (MCP) feature that lets a server ask the user for more information through the client. In URL mode, the server sends the user to an external URL for sensitive interactions that must not pass through the client. That URL can be forwarded: an attacker who receives it can send it to a victim. The 2026-07-28 specification therefore says that the MCP server **MUST** verify the identity of whoever opens the URL before accepting information.

The risk is easiest to see when URL mode starts an OAuth flow in which the MCP server acts as an OAuth client of a third-party service. Without mitigation, the attack runs as follows:

1. Alice, a malicious user connected to a benign server, triggers an elicitation request.
2. The server generates an authorization URL for the third-party authorization server.
3. Alice's client displays the URL and asks for her consent.
4. She does not click it. She tricks Bob, another user of the same server, into clicking it.
5. Bob completes the authorization, believing that he is approving his own connection to the server.
6. The callback or redirect arrives from the third-party authorization server, and the MCP server assumes that it answers Alice's request.
7. The third-party tokens are bound to Alice's session and identity instead of Bob's, which amounts to an account takeover.

The server in this sequence is benign, yet it attaches the result to the wrong person. To prevent the attack, the server **MUST** ensure that the user who started the elicitation request, meaning the end-user accessing the server through the MCP client, is the same user who completes the authorization flow. Many techniques achieve this, and the best one depends on the implementation.